After experimenting with table-only answers, a geneticist named Lucía deleted the instruction from Claude's Settings. Her long-running chat still returns tables, and she wonders whether the deletion failed.

The instruction existed in two places, and each needs its own cleanup. A standing instruction, the kind saved in Settings to apply to future chats, is removed by going back to Settings and deleting it, which she has done. Earlier, though, she also typed the request directly into that one chat, and the chat still holds it. She undoes it by sending a new message there:

```
You can stop answering in tables now. Answer in whatever form suits the question.
```

If she has trouble finding or deleting the instruction in Settings, she can ask Claude for help.